# Worked example: tracing one query through Claude re-ranking

This trace uses the query from the Claude Academy course on Claude with Google Cloud's Vertex AI: "what did the eng team do with INC-2023-Q4-011?". Re-ranking means having Claude reorder search results after the search itself has run.

**Steps 1 and 2: search and merge.** The hybrid search queries the vector index and the BM25 index, and the results are merged. At this stage the Cybersecurity section ranks first. That order is unsatisfying, because the Software Engineering section is the one that specifically mentions the engineering team along with the incident.

**Step 3: send the merged results to Claude.** The re-ranking prompt carries the user's question and every candidate document, each labeled with an id. It asks Claude to select the `k` most relevant documents, where `k` is the number of results wanted, in order of decreasing relevance. The course's template opens with the task, puts the query in `<question>` tags and puts the joined candidates in `<documents>` tags. With the query filled in, it begins:

```text
You are about to be given a set of documents, along with an id of each.
Your task is to select the {k} most relevant documents to answer the user's question.
Here is the user's question:
<question>
what did the eng team do with INC-2023-Q4-011?
</question>
Here are the documents to select from:
<documents>
{joined_docs}
</documents>
```

In the unfilled template, `{query_text}` stands where the question appears. `{joined_docs}` is replaced by the candidates, Cybersecurity and Software Engineering among them.

**Step 4: read the reordered list.** Claude sends back the most relevant documents in their new order, and that list takes the place of the merged results from step 2.